**Q: I'm having Claude label tweets "Positive" or "Negative". Seems trivial, since happy words mean positive. Is there anything tricky I should watch for?**

Sarcasm is the corner case that breaks the "happy words mean positive" assumption. Take the tweet "Yeah, sure, that was the best movie I've seen since 'Plan 9 from Outer Space'". On the surface it appears positive, because it calls the film "the best movie". It is actually sarcastic and negative, since Plan 9 is famously one of the worst movies ever made. The correct label is "Negative". To deal with tweets like this, add examples to your prompt that show Claude how tricky, sarcastic cases should be classified.